**Two teams, two observability vendors, one shared workspace. If both add an OpenTelemetry destination for the Claude API, which one wins?**

Neither wins, because both receive the spans. A destination is a saved OTLP endpoint with its credentials, and the Claude API sends spans to every enabled destination that covers the workspace where the request or Managed Agents session runs.

Two conditions decide delivery: the destination is enabled, and its **Workspaces** setting (**All**, **Selected** or **All except**) includes that workspace. If one team shouldn't get the shared workspace's spans, leave it out of that team's **Selected** list, or exclude it with **All except**.